A data protection impact assessment (DPIA) is required under GDPR, the General Data Protection Regulation, for processing likely to result in high risk to individuals, according to the `compliance-check` skill in Anthropic's Legal Productivity Plugin. The skill also says a Data Protection Officer (DPO) must be appointed where required, and it gives three cases: a public authority, large-scale processing of special categories, and large-scale systematic monitoring.